Batch requests on the Claude API are single-shot: there is no mid-batch tool loop in which the model calls a tool, receives a result and continues. A workflow built on such a loop can sometimes still be batched by flattening it. Flattening means pre-fetching the loop's inputs up front so that the whole task becomes one batchable request, which changes how the model reasons.